# Design Note: From One MCP Handshake to Per-Request Metadata

**Context.** This note summarizes how SEP-2575, a Model Context Protocol (MCP) proposal created on 2025-06-18, relocates the protocol version. The proposal is Final and stands as a historical record; implementers should confirm requirements in the current MCP specification.

**Earlier behavior.** At the time of the proposal, three pieces of information were fixed by a required 3-way initialization handshake that had to finish before any resources moved:

1. The MCP protocol version
2. Server capabilities and `serverInfo`
3. Client capabilities and `clientInfo`

**Problem.** Running the handshake created state that later messages between client and server were expected to rely on. Because the negotiations shared a single phase, they also appeared linked, most notably capability exchange and a mandatory connection lifecycle.

**Change for the first item.** The version MUST now be embedded in the `_meta` field of each request payload. The TypeScript diff to `RequestMetaObject` is:

```ts
export interface RequestMetaObject extends MetaObject {
  progressToken?: ProgressToken;
+ "io.modelcontextprotocol/protocolVersion": string;
}
```

The question mark makes `progressToken` optional, while the new key has none and is a required string. Further per-request fields (clientInfo, clientCapabilities, logLevel) are introduced separately in the same proposal.

**In scope.** SEP-2575 deals exclusively with removing the initialization handshake and providing stateless replacements for version negotiation, discovery and capabilities.

**Out of scope.** Session management belongs to other proposals. SEP-2322 and SEP-2567 address it, covering both transport-level and application-level sessions.